Three finished clips sit in a folder, and Dmitri, who makes ads for a board-game café, wonders whether he must convert them to matching formats before stitching them into one video.

He does not, if he followed the QuickDesign skill's voice-continuity workflow. Its last step joins the segments with the QuickDesign CLI's `quickdesign video concat`, or alternatively with `ffmpeg -c copy`. The join works because every segment is a fresh output of Seedance 2.0 R2V, the reference-to-video model: segment 1 was generated with native audio, and the later segments were generated the same way with segment 1's audio passed as `--reference-audio`. All of them therefore share the same codec, resolution and audio parameters, and Dmitri can concatenate them as they are.